When Go code already knows a plugin's ID, GET /v1/organizations/plugins/{plugin_id} retrieves that one organization plugin as `*anthropic.Plugin`; the Anthropic Go SDK names this call `client.Organization.Plugins.Get`, and it expects a query struct beside the ID. For the collection, GET /v1/organizations/plugins gives a `*pagination.PageCursor[anthropic.Plugin]`, and the matching method is `client.Organization.Plugins.List`. The two methods use different query types.

```go
var getQuery anthropic.OrganizationPluginGetParams
plugin, err := client.Organization.Plugins.Get(ctx, pluginID, getQuery)

var listQuery anthropic.OrganizationPluginListParams
page, err := client.Organization.Plugins.List(ctx, listQuery)
```